`allowed_domains` is a setting of the `web_search` tool in Claude Managed Agents (beta). In a cloud environment with `limited` networking, the sites an agent needs go in the environment's `allowed_hosts`, the host list that also applies to the tool. Listing the same sites in `allowed_domains` as well makes `web_search` search those sites. The Java and PHP SDKs name the field `allowedDomains`, and the C# and Go SDKs name it `AllowedDomains`.